**I assumed Anthropic added Code with Claude: Extended because the main event was oversubscribed. Is that the actual reason?**

Yes. Anthropic said that demand to attend Code with Claude in person far exceeded its expectations, and that it added a second day so that more people could have access to the event experience. That added day was Code with Claude: Extended, and it was set aside just for independent developers and early-stage founders. The London edition was dated 20 May 2026.